Start with little, search when necessary, then select and call: Claude 4.5 and later models follow that order when most of a catalog is deferred with `defer_loading: true`. The opening context holds none of the deferred definitions, only the tools left non-deferred and the one used for searching. Additional tools become available to choose from after a search turns them up. The Claude Platform feature behind this sequence is the tool search tool.